`/pdf-viewer:annotate` is a command in the PDF Viewer plugin, which Anthropic publishes in its GitHub repository anthropics/knowledge-work-plugins. It sets up collaborative PDF annotation: Claude is directed to walk through the document with the user, proposing and applying annotations one section at a time. The user reviews each batch in the live viewer before Claude goes on. The command takes a path or URL to the PDF as its argument, as its front matter shows:

```yaml
description: Collaboratively annotate a PDF — propose markup, review together, iterate
argument-hint: "[path-or-url]"
```